A résumé-builder startup runs a free tier on `claude-haiku-4-5-20251001` and a paid tier on `claude-opus-4-6`. Both show the résumé appearing live from a tool call, and the founder wants to know which upgrades keep that working.

The live view uses fine-grained tool streaming on the Claude API: unbuffered, unvalidated tool input, turned on with `eager_input_streaming: true` per tool on a streaming request. These Opus, Sonnet and Haiku models support it:

- Opus: `claude-opus-5-6`, `claude-opus-5-5`, `claude-opus-5`, `claude-opus-4-8`, `claude-opus-4-7`, `claude-opus-4-6` and `claude-opus-4-5-20251101`
- Sonnet: `claude-sonnet-5-6`, `claude-sonnet-5-5`, `claude-sonnet-5` and `claude-sonnet-4-6`
- Haiku: `claude-haiku-5-5` and `claude-haiku-4-5-20251001`

Both current models are listed. The free tier can move to `claude-haiku-5-5` and the paid tier to `claude-opus-5-6` with support intact. Several Fable and Mythos models support the feature as well.